**The validation dossier in the binder-gauntlet skill**

Binder-gauntlet is a skill in Anthropic's anthropics/life-sciences GitHub repository for validating de novo designed protein binders, which are proteins designed computationally to attach to a chosen target. Part A of the skill holds binding-validation checks and Part B holds a developability profile. Part C, Reporting, defines the two things Claude hands over.

The first is a markdown dossier built on the template references/dossier-template.md. It covers nine topics:

1. binding evidence beyond the objective, with controls and the consensus call
2. function/blocker
3. specificity and species cross-reactivity
4. robustness
5. native context
6. developability per design
7. interface metrics (uncalibrated)
8. candidates set aside and why
9. not checked and why

Topic 4 gathers four kinds of evidence. Pose persistence concerns how stable the predicted binding pose is across seeds and predictors. Self-association asks whether two copies of a binder co-fold into a dimer. Refold-alone means folding the binder with no target present. Binding-dead mutants, proposed interface changes expected to collapse the prediction, are reported for the lead designs.

The second deliverable is a single per-design CSV. Its key is the binder sequence, so its rows can be joined to whatever table already lists the designs.

The skill also constrains how limits are worded. Claude is told to take the limits language from references/honest-limits.md and to use it verbatim or close to it in the dossier.